**Troubleshooting: errors, stops and refusals in the Anthropic Java SDK**

**`errorType()` does not compile on a caught exception.** The method was added to `AnthropicServiceException` in version 2.19.0 (2026-03-31). Upgrade to at least that release to write code like this:

```java
try {
    // call the Claude API here
} catch (AnthropicServiceException e) {
    System.out.println(e.errorType());
}
```

**Message responses expose no `stop_details`.** Structured `stop_details` on message responses arrived in 2.20.0 (2026-04-01). A later change affects beta messages: version 3.27.0 (2026-12-22) made `stopDetails()` return the `BetaStopDetails` union, and a library built against an earlier version can throw `ClassCastException` until it is rebuilt. A refusal's category is then read this way:

```java
message.stopDetails().flatMap(BetaStopDetails::refusal).flatMap(BetaRefusalStopDetails::category)
```

**Stop-reason handling has no case for `model_context_window_exceeded`.** A stop reason is the value that reports why a response ended. This one was added in 2.51.0 (2026-07-23), so handling written against older releases should be checked for it after an upgrade.

**Server-side fallbacks on refusal are not supported by the API provider.** Version 2.39.0 (2026-06-09) added claude-mythos-5 and claude-fable-5 with support for server-side fallbacks on refusal. Some API providers do not support server-side fallbacks, and for those the same release added client-side fallbacks middleware. Use the middleware with such a provider.

**The client offers no interceptors.** Interceptors support was added to the client in 2.36.0 (2026-06-04), five days before the fallback release. Any version from 2.39.0 onward therefore came after both additions.